**Q: A coworker insists streaming is always on out of the box in self-hosted Claude Managed Agents. Our server uses the `gateway` provider in `vertex-raw-predict` format and nobody touched the setting. Is she right?**

Not for your setup. The `gateway` provider's `streaming` setting, `inference.gateway.streaming`, is off by default for two formats: `vertex-raw-predict` and `bedrock-invoke`. With either format and an untouched setting, your replies don't stream.

This matters when only long replies fail. Because your server isn't streaming, the fix is to raise the read timeouts of the model gateway and its proxies to match `limits.model_call_timeout`, which defaults to 20 minutes. Turning off gateway buffering is the fix for servers whose replies do stream.